**Claude Enterprise: where are the retention and Compliance API controls, and who flips the API on?**

Both live in Organization settings. Retention there is the organization-wide window for how long conversation content is kept. The Compliance API, which carries activity feed events, chat data and file content, is turned on by the Primary Owner, so involve that person if you hold a different role. It is generally available for Claude chat on Enterprise plans, excluding Public Sector organizations. The help center has a setup article for each: "Configure custom data retention controls for Enterprise plans" covers the window, and "Access the Compliance API" covers enabling the record and routing it into your existing review.